# Memory Aid: Claude Models That Share a Lifecycle Date

Several Claude models from different families fall on the same day, which makes their dates easier to learn in pairs. All dates apply to Anthropic-operated platforms such as the Claude API. Deprecated means working but no longer recommended, Retired means requests fail, and Active means fully supported.

**February 19, 2026.** Two models were retired: `claude-3-7-sonnet-20250219` (deprecated October 28, 2025) and `claude-3-5-haiku-20241022` (deprecated December 19, 2025). On the same day `claude-3-haiku-20240307` was deprecated, and it was retired on April 20, 2026.

**April 14 and June 15, 2026.** `claude-opus-4-20250514` and `claude-sonnet-4-20250514` were both deprecated on the first date and retired on the second.

**Retirements without a partner.** `claude-opus-4-1-20250805` was deprecated on June 5, 2026 and retired on August 5, 2026. `claude-sonnet-4-5-20250929` was deprecated on September 30, 2026 and retired on November 30, 2026.

Among Active models, the shared dates are tentative earliest retirement dates:

| Not sooner than | Active models |
| --- | --- |
| June 9, 2027 | `claude-fable-5`, `claude-mythos-5` |
| September 1, 2027 | `claude-fable-5-1`, `claude-mythos-5-1` |
| November 9, 2027 | `claude-fable-5-2`, `claude-mythos-5-2` |
| December 21, 2027 | `claude-opus-5-6`, `claude-sonnet-5-6` |

Fable and Mythos match version for version. The exception is `claude-mythos-preview`, which was deprecated on June 9, 2026 and has a retirement date still to be announced.

A matching version number does not always mean a matching date. `claude-opus-5-5` is listed as not sooner than September 22, 2027, and `claude-haiku-5-5` as not sooner than October 7, 2027. Other Active models with dates of their own include `claude-opus-5` (not sooner than July 24, 2027) and `claude-haiku-4-5-20251001` (not sooner than October 15, 2026).